**Q: I'm new to Celigo. Am I right that a "flow" only runs on a timer? And does the Celigo plugin for Claude help with building one?**

A timer is only one of the two triggers. Celigo flows are pipelines that move data from source systems to destination systems, either on a schedule or in response to events. The Celigo plugin, listed in the Claude marketplace, has a skill for building them, named `building-flows`. Scheduling is among the topics that `building-flows` covers, along with chaining and error management.